A research software engineer supporting a hospital trials unit wants to know exactly how the final protocol file is built, in case she needs to reproduce it by hand. Anthropic's clinical-trial-protocol skill, in the healthcare plugin of the anthropics/healthcare repository, uses a single shell command in its Step 5:

```bash
cat waypoints/02_protocol_foundation.md waypoints/03_protocol_intervention.md waypoints/04_protocol_operations.md > waypoints/protocol_complete.md
```

The order matters because the files hold Sections 1-6, 7-8 and 9-12 respectively, so listing them this way keeps the numbering in sequence. After the command runs, the skill has Claude confirm that `waypoints/protocol_complete.md` was created, check its file size and line count to ensure all content was included, and display the file statistics.